# `inferenceVertexProjectId` and `inferenceVertexWorkforceUserProject` consent rule

`inferenceVertexProjectId` and `inferenceVertexWorkforceUserProject` are Claude Desktop configuration keys for Vertex AI whose values follow the Google Cloud project format. Claude Desktop v1.40609.0 (2026-08-27) made them `consentRequired`: the user has to consent when either key is delivered by a bootstrap URL (a remote configuration address) that the user configured themselves. A bootstrap URL set by device management never prompts, and neither does one covered by `trustBootstrapDelivery: true`. Values for both keys must match this pattern:

```
^[a-z0-9][a-z0-9.:-]*$
```